Tomás finished building an MCP server for his team's recipe database and expected to upload the compiled files straight to the MCP Registry, the way he would upload a zip to a download site. That is not how the MCP Registry (currently in preview) works. It stores metadata about servers and hosts no artifacts, so the code has to live somewhere else.

For a package-based MCP server, the order is fixed. Tomás publishes the package first, which for his TypeScript server means npm. Only after the package exists on npm does he publish the server to the MCP Registry with the `mcp-publisher` CLI tool. This is also the reason an npm account is needed for an npm-based server.